**Inherited a firewall with 34.162 rules for Anthropic?**

A configuration handed down from a previous administrator might still permit `34.162.183.95/32`, `34.162.142.92/32`, `34.162.136.91/32`, `34.162.102.82/32` or `34.162.46.92/32` as sources of Anthropic requests. Anthropic's services no longer send from any of these five addresses, so remove each entry wherever it appears, in the firewall or in an IP allowlist. Anthropic refers to the group as its phased-out outbound IP addresses.